The anthropic-sdk-rust `CLAUDE.md` has a verification rule for statements about how the Claude API behaves. A claim such as "the API rejects X" must be checked against the official API docs before a contributor writes it in a comment, an error message or a PR. A third-party page doesn't count as support for the claim, and neither does a bug report.